Claude Sonnet 5.6, whose model ID is `claude-sonnet-5-6`, was released on six platforms on December 21, 2026. One was the Claude API. Two were on Amazon's cloud: Amazon Bedrock (`bedrock-runtime`) and Claude Platform on AWS. Two more were on Google's: Claude Models on Google Cloud (Anthropic managed) and Claude Models on Google Cloud (Google managed). The sixth was Claude in Microsoft Foundry.